Back from a week's leave, a patent associate cannot remember which client she was last working on. She goes looking for some hidden file that tracks it.

No separate state file exists. In the matter-workspace skill of the ip-legal plugin, part of Anthropic's claude-for-legal repository, the single source of truth is one line: `Active matter:`, under `## Matter workspaces` in the practice-level CLAUDE.md. A matter is one client's or engagement's separate workspace, and that line names the current one.

Two subcommands exist to set it. `/ip-legal:matter-workspace switch novacorp-fto` edits the line to name that matter, while `/ip-legal:matter-workspace none` detaches from every matter. The results look like this:

```
Active matter: novacorp-fto
```

```
Active matter: none — practice-level context only
```

Reading that line in `~/.claude/plugins/config/claude-for-legal/ip-legal/CLAUDE.md` tells the associate where she left off.